A meeting-notes app charges Claude API usage to each client company's own Claude organization. One morning, every summary for a single client fails with an unfamiliar error code, while other clients are fine:

```text
user_profile_billing_not_authorized
```

This is the error the Claude API gives after a connection ends in Claude Platform OAuth, which is in beta. A connection is the link that a customer's administrator approves so the app can bill that customer. Once it has ended, for example through a request to `https://auth.claude.com/v1/oauth/revoke`, the Claude API refuses requests that bill that customer with this error, and the connection's tokens stop working.

The app can respond by pausing that client's jobs and checking whether the link has ended. One caveat applies to older links: an access token from a connection approved with the deprecated `org:billing_attribution` scope might work until it expires.